`settings.environment_id`, a String attribute of the Anthropic Terraform provider's `anthropic_beta_claude_tag_slack_workspace` resource, names the environment Claude's sessions run in. It accepts two kinds of identifier. One starts with `env_` and identifies an active environment of the organization. The other starts with `ccpool_` and identifies a self-hosted runner pool of the organization that every member may use. Null clears the attribute.